**Code review: adding a second repository to a Claude Managed Agents session (Python)**

The change under review extends a script that ran a Claude Managed Agents session against a frontend repository only. The author needs the agent to see the backend as well and proposed attaching it to the session that was already running.

*Comment 1: the approach needs to change.* A repository is attached to a Managed Agents session for that session's whole lifetime. The set of mounted repositories cannot be edited afterward, so gaining the backend means creating a new session.

*Comment 2: one session can hold both.* There is no need for a session per repository. The `resources` array, which lists what gets mounted in the session's sandbox, takes one `github_repository` entry for each repository. The C# and Go SDKs spell the array `Resources`. Suggested replacement:

```python
resources = [
    {
        "type": "github_repository",
        "url": "https://github.com/org/frontend",
        "mount_path": "/workspace/frontend",
        "authorization_token": "ghp_your_github_token",
    },
    {
        "type": "github_repository",
        "url": "https://github.com/org/backend",
        "mount_path": "/workspace/backend",
        "authorization_token": "ghp_your_github_token",
    },
]

session = client.beta.sessions.create(
    agent=agent.id,
    environment_id=environment.id,
    resources=resources,
)
```

*Comment 3: check each entry separately.* The `url`, `mount_path` and `authorization_token` fields are set per entry. Each URL has to be the HTTPS form `https://github.com/<owner>/<repo>` with no `.git` suffix, because SSH URLs and other forms are rejected with an `invalid_request_error`. Prefer fine-grained personal access tokens with the minimum permissions required.

*Comment 4: record the status in the script's notes.* GitHub access in Managed Agents is a beta feature whichever model the agent uses, and it requires the beta header `managed-agents-2026-04-01`.